Teams reaching Claude through a cloud provider can tune token spending just as Claude API users can. On Microsoft Foundry, on both the Google managed and Anthropic managed forms of Claude Models on Google Cloud, on Claude Platform on AWS, and on Amazon Bedrock including bedrock-runtime, the effort parameter has stable status. Effort is also ZDR (zero data retention) eligible, subject to the restrictions on Covered Models.